Keeping a copied JSON Schema aligned with the real Claude plugin marketplace schema is work that one CI action avoids entirely. The authoritative schema is a Zod definition that ships inside `@anthropic-ai/claude-code`, so a fresh install of that package on each run brings the definition along, and `claude plugin validate` decides whether the marketplace file is correct. Nothing is vendored and no JSON Schema is fetched. This is step 20 of `validate-plugins`, the composite action in the GitHub repository anthropics/claude-plugins-community.